Every time Priya runs a single cell analysis, she digs out a text file of terminal commands that a former student left behind, then keeps a browser tab open to see whether the job has finished. The 10x Genomics extension in the Claude Desktop App replaces both habits with natural language prompts. Instead of command-line tools or web interfaces, she asks Claude in ordinary sentences to carry out each stage: uploading data, configuring and launching Cell Ranger pipelines, monitoring the status of an analysis, and downloading results. She might write, for example, that she wants to know whether yesterday's run is complete and, if it is, to download the results. Using the extension requires a 10x Cloud Analysis account.